The Anthropic Education Report "How people check Claude's work" (September 2026) added human review after an LLM had coded its interview transcripts into themes. A human evaluator reviewed at least 10% of every theme to identify coding inconsistencies. The coding rubric was edited based on that review, and every affected dimension was re-coded in full against the revised rubric. A human then reviewed and analyzed all of the newly coded data sets.